**`tool_parameters` on Claude Code's tool result event**

`tool_parameters` is a JSON string of tool-specific parameters on the OpenTelemetry event `claude_code.tool_result`. Claude Code emits it when `OTEL_LOG_TOOL_DETAILS=1` is set. Its contents depend on the tool. MCP tools include `mcp_server_name` and `mcp_tool_name`, the Skill tool includes `skill_name`, and the Agent tool or legacy Task tool includes `subagent_type`. One exception to the flag exists: for Claude Desktop's in-process servers, in sessions that Claude Desktop owns, the `mcp_server_name` and `mcp_tool_name` pair is included even when the flag is off.